**Q: Didn't give a date when asking for TRES recon gaps. What date gets used?**

Today's. The tres-recon-gaps skill in the TRES Finance plugin for Claude Code instructs Claude to settle the target date before fetching any data, because TRES Finance reconciliation queries are scoped to one specific date through the `endDate` parameter.

When you state a date explicitly, the skill has Claude use it. When you don't, Claude is told to assume today's date and let you know, with a message like this: "I'll fetch reconciliation gaps for today (YYYY-MM-DD). Let me know if you want a different date." Dates are written in ISO format, `YYYY-MM-DD`, throughout the workflow.